A community question or a new hire wave counts as a specific outreach hook because it is a concrete action, while an industry trend or the line "I noticed you're a customer" does not. Specificity is weighed together with recency, meaning the last 7–14 days, and with relevance to what the user's product delivers. From that ranking Claude is told to keep between one and three hooks. The instruction comes from compose-outreach, a skill in the partner-built Common Room plugin in Anthropic's knowledge-work-plugins repository.